Priya maintains an older Android banking app written in Java, and a teammate wants to add a support chat assistant using example code he found in Kotlin. She wonders whether the two languages talk to the embedded web chat differently, which would force her to learn two designs.

The Android reference map in the virtual-agent skill of the Zoom plugin, a partner-built plugin in Anthropic's knowledge-work-plugins repository, addresses this. Among its observed sample patterns for Zoom Virtual Agent on Android, it notes that the Java and Kotlin implementations follow the same bridge contract. The bridge is the link between the JavaScript side and the native Android code. Since both sample languages share that contract, Priya can read the Kotlin example to understand the bridge and expect the Java sample to match it. This is an observation about the samples.